**Q: Could someone give me a runbook for lifting the event read limit on a Docker Compose install of self-hosted Claude Managed Agents?**

The limit, which caps how much of one thread's events the server reads into memory, follows the container's memory limit by default:

1. Give the `cma-server` service a memory limit of 6 GiB or more in `docker-compose.yml`.
2. Wait until sessions are idle and their sandboxes have stopped. Going earlier interrupts sessions or loses unsaved memories.
3. Open a terminal that has no `ANTHROPIC_`, `CMA_`, `SSL_CERT_`, or proxy variables set.
4. Recreate the container with the same `COMPOSE_FILE` value or `-f` options that started the stack:

```bash
docker compose up -d --force-recreate cma-server
```

5. Run `docker compose ps cma-server` and look for `healthy`.